Mei is a bookkeeper who switches between several clients a day in Claude Desktop on 3P. At the end of the month, questions she asked for a bakery appear under a dental practice that she had worked on earlier the same day.

The client label is a usage tag (beta), defined by her administrator so the firm can see what work costs. A new chat, session, or scheduled task starts with the tag values that the user last chose on that computer. Mei had chosen the dental practice in the morning, so later chats began with it. Quick Entry uses the same values and doesn't show them.

When she moves to another client, Mei sets the value in the chat's **+** menu under **Tags**, or selects the tag in the title bar to change it. Tags on chats, sessions, and scheduled tasks need Claude Desktop 19.28495.1 or later.